To tell a seller how an action on Common Room contacts turned out, Claude is given a fixed format. It opens with a line naming the run, its destination and its contact count, lists how many contacts succeeded, failed or are pending, and ends with a table whose columns are shown here:

```
| Failure reason | Contacts | Fix |
|---|---|---|
```

Any reason entered in that table must be one that appears in the action log. This format is the results template of contact-actions, a skill in the partner-built Common Room plugin in Anthropic's knowledge-work-plugins repository.